**We're on Google Cloud's Agent Platform with an allowlist of version prefixes, and Claude Code fell back to a model that isn't on it. I thought that was impossible?**

It can happen with availability fallback. On Amazon Bedrock, Google Cloud's Agent Platform, and Microsoft Foundry, the replacement model Claude Code chooses may lie outside a prefix-matched `availableModels` allowlist. Prefix matching means an entry such as `claude-sonnet-4-5` also matches later model IDs that extend it with another segment.

The fix is a second setting. Add `enforceAvailableModels` to your managed settings alongside `availableModels`, and the replacement model stays on the allowlist.